**How do I keep allowed shell commands from bypassing the auto mode classifier?**

*I have plenty of Bash rules in `permissions.allow`. In Claude Code's auto mode, I don't want a match on one of them to let a command skip review.*

Set `autoMode.classifyAllShell` to `true` in user or managed settings:

```json
{
  "autoMode": {
    "classifyAllShell": true
  }
}
```

While the auto mode classifier is reviewing commands, Claude Code then turns off the Bash and PowerShell rules in your `permissions.allow`. A command Claude runs no longer gets past the classifier by matching one of those rules.

The key needs Claude Code v2.1.193 or later, and it behaves differently in a Code Mode session.